A media group with several linked organizations wants one scheduled job that reconciles logged security sign-offs with current results. The developer needs an order of operations.

The Compliance API's daily Security posture check supplies it. Each run starts after the day's daily re-read of the Activity Feed completes, so that late activities are stored. The run then proceeds as follows:

1. List the linked organizations with List organizations, which gives the `uuid` of each.
2. Call the Security posture endpoint once for each organization.
3. Apply the set-aside rules, which remove activities and entries that cannot be compared.
4. Group the remaining stored attestation activities by security control and take the newest by `created_at`, giving one activity or none.
5. Find each remaining control's row in the decision table.

Every control fits exactly one row, and its verdict is Match, Expected, or Look into.